Two unknowns block a new hire at a solar-installation quoting service. She was asked to get Claude's safety data flowing into the company's Amazon S3 bucket, but she can't tell whether her company has the program, or whether her own login is enough.

Both are prerequisites for customer-owned storage, the Enterprise Frontier Safeguards (EFS, in beta) feature that keeps a workspace's Sealed Safety Data in your own cloud bucket.

To check access, open the Programs page in the Claude Console at https://platform.claude.com/settings/programs. An organization that has EFS sees it listed there with a **Configure** button.

As for the login, the setup needs an Organization Admin in the Claude Console. That person gets the setup file and connects the bucket. If she doesn't hold that role, she needs to bring in a colleague who does.